When two writers change the same Model Context Protocol resource, one update can be lost, and a client sometimes needs to create a resource only if none is present. The Filesystems Working Group, which is chartered to bring filesystem semantics to MCP Resources, intends to specify how the lost update is avoided and how the create-if-absent precondition works. Its charter files both under the name optimistic concurrency control.